The breakdown-diagnosis skill in Anthropic's Claude for Manufacturing plugin includes a coverage check on its sensor window, the period of sensor data pulled from before a machine failure. Claude is told to verify that the window covers the failure event. If it does not, the skill requires two things: Claude says so, and it does not reason from adjacent data as if that data were the event.